A repository maintainer committed sandbox entries to the project's `.claude/settings.json`, and they work on her personal laptop. A teammate on a company-managed machine reports that one of them seems to have no effect, although the file is identical.

Stricter settings from outside the repository are a likely cause. Claude Code normally merges sandbox lists across the settings files that a session loads, but it can ignore some sandbox entries and settings in a repository's settings files in two cases. The first is when `allowManagedDomainsOnly`, which limits allowed domains to entries from managed settings, is `true`. The second is when `sandbox.allowUnsandboxedCommands`, which governs Claude's retries outside the sandbox, is `false` in managed settings or in `--settings`. The teammate should find out whether the organization's managed settings, or a `--settings` value used at launch, contain either of those values.